# Choosing where to ask Claude in Claude Tag: a decision guide

Claude Tag puts Claude in your team's workspace alongside everyone else, so the choice of where to bring it a request works the same way as it does for a human colleague. There are three destinations: a direct message (DM), a private channel, or a public channel. Begin with one question: who is this work for?

**Only you.** Send Claude a DM. The test is whether you would have messaged a teammate directly about the same thing. The answer, along with any corrections Claude saves in that conversation, remains with you, and your colleagues get no benefit from it.

**One specific group.** Post the request in that group's private channel. Work that belongs only to that group is well placed there.

**Anyone on the team.** Use the public channel where that kind of work already happens. If a teammate outside your immediate circle could make use of the result, this is the destination.

**More than one of these fits.** Pick the public channel. Public channels are the default place to work with Claude, and a DM or private channel is the choice for work that is limited to you or to a group.

| Who the work is for | Where to ask Claude |
|---|---|
| You alone | DM |
| A particular group only | That group's private channel |
| Anyone on the team | The public channel for that work |
| Several places would do | The public channel |